**Adding a colon to line 19 while keeping its indentation**

Line 19 of a sample Python file, `primes.py`, is an indented `for` loop header that lacks its colon. To correct it, `claude-opus-5-6` quotes the whole line, leading spaces and all, then supplies the same indented line with `:` appended. The tool input reads:

```json
{"command": "str_replace", "path": "primes.py", "old_str": "    for num in range(2, limit + 1)", "new_str": "    for num in range(2, limit + 1):"}
```

The indentation appears in both strings. This input goes to the `str_replace` command of `str_replace_based_edit_tool`, the text editor tool in the Claude API.